Deciding whether a circuit board reference design is correct is not trivial, because a chip's documentation is often underspecified about exactly which components and parameters are required. An absolute assertion like "a 20uF capacitor between power and ground" was therefore replaced with a higher-level requirement like "at least 22uF of capacitance between power and ground", so that the model's signal stayed accurate without being overly restrictive. Anthropic and Diode Computers encoded such requirements in a custom testbench that graded each reference design.